**Q: macOS, Claude Code sandbox won't start, and I get `sandbox_apply: Operation not permitted`. What does it mean?**

The likely cause is another sandbox. That error appears when macOS refuses to start Claude Code's sandbox:

```
sandbox_apply: Operation not permitted
```

Claude Code 2.1.333 (November 30, 2026) improved the error for this case so that it names another sandbox as the likely cause. Begin by checking whether some other sandbox is involved in how you run Claude Code. The message calls this the likely cause, not a certain one. If your error gives no such hint, run `claude --version` to see whether you are on a release older than 2.1.333.